Noor commutes by train through several tunnels. She wants to start a long refactoring job on her team's Windows build machine before leaving the office, and she worries that the work will stop the moment her laptop loses its link.

She is using a Claude Desktop SSH session, which runs Claude Code on the remote machine. On a Windows remote machine, whether a task survives depends on the SSH server. With Microsoft's OpenSSH Server 9.5, a task keeps running while Claude Desktop is disconnected. It also keeps running with any other SSH server that lets a program outlive the connection that started it.

Noor should ask which SSH server and version the build machine has. Microsoft's OpenSSH Server is the one to use for Windows remote machines, and with version 9.5 her task continues through the tunnels.